A piano teacher preparing for a lesson with a young beginner wanted a short piece that the student could both hear and follow with her eyes. She already used Claude, and she wondered whether it could write notated music and then sound it out, rather than only describe a melody in words.

Play Sheet Music, a plugin in the Claude marketplace on claude.com, covers this. Its listing reads: "Ask Claude to generate and play some sheet music for you with a visual component." That matches what the teacher needed: Claude produces the sheet music, plays it, and pairs it with something to look at.

To use it, she opens the Play Sheet Music listing, selects "Add to Claude" (the link opens in a new tab), and then asks Claude to generate and play some sheet music.